**The issuer `name` field in self-hosted Claude Managed Agents**

`name`, in an `auth.issuers` entry of a self-hosted Claude Managed Agents settings file, serves two purposes. It labels the identity provider in the server's log lines, and the server records it as part of the creator of each resource. Don't change it once people have created resources.

```yaml
auth:
  issuers:
    - name: okta
```